**When to give up on threading a conversation**

*Create works, continue 404s, I replay, continue 404s again. Is there a point where I should stop recreating the message thread?*

Yes. In the message threads beta on the Claude API (`message-threads-2026-08-12`), a 404 on the continue request right after a replay can mean the API is unable to store that conversation, for instance because it's very large. Send it as an ordinary request without the `thread` field.

The SDK thread helper makes this switch if you create it with `unsupported_request_behavior` set to `continue_unthreaded`. The option is `unsupportedRequestBehavior` in TypeScript, Java and PHP, and `UnsupportedRequestBehavior` in Go and C#. The value is `:continue_unthreaded` in Ruby, `CONTINUE_UNTHREADED` in Java, `ContinueUnthreaded` in C# and `BetaMessageThreadUnsupportedRequestBehaviorContinueUnthreaded` in Go. Without that setting, the helper replays on every turn.